# Troubleshooting: 400 and 404 from `organization_id` on List Plugin Marketplaces

`GET /v1/organizations/plugin_marketplaces` in the Claude API lists the marketplaces that Plugins live in. Its `organization_id` query parameter names the organization to read.

**Symptom: the request returns 400.** The value has the wrong form. The parameter takes either the organization's UUID or its ID prefixed `org_`, and anything else produces a 400.

**Symptom: the request returns 404.** Three causes are worth checking in turn.

1. *The key cannot read other organizations.* Reading a child organization requires a key with `read:org_audit` or `read:compliance_org_data` that was created for all of a parent organization's linked organizations. Every other key may pass only the ID of its own organization, and naming a different one gives a 404.
2. *The target is not a child of the key's parent.* A parent-wide key reaches that parent's children only.
3. *The Plugins API is not available in the target.* The API serves Claude Enterprise organizations. A Claude Platform (Claude Console) organization lacks it, as does an organization with HIPAA readiness enabled, so a child of either kind returns 404.

**Check: the parameter was omitted.** For a key with no organization of its own, `organization_id` is required on every call.

**Check: the credential type.** The endpoint accepts an Admin API key scoped `read:plugins` or `read:org_audit`, or a Compliance Access Key scoped `read:compliance_org_data`. That last scope is honored only while the Compliance API is enabled.

A correctly formed request, with the child's ID in `CHILD_ORG_ID`:

```bash
curl "https://api.anthropic.com/v1/organizations/plugin_marketplaces?organization_id=$CHILD_ORG_ID" \
    -H 'anthropic-version: 2026-10-21' \
    -H "Authorization: Bearer $ANTHROPIC_API_KEY"
```